**Q: Claude's first answer missed the point. Do I have to throw it away and start from scratch?**

No, you can give Claude feedback on the answer it produced. Feedback takes three forms. You can provide follow-up instructions, such as "Add an example to the second paragraph." You can provide a clarification, such as "By 'clients' I meant the shops we supply, not the shoppers." Or you can ask Claude to rewrite the answer, for instance "Rewrite this for someone new to the topic."

Pick the form that matches the problem. A misunderstanding calls for a clarification, a missing piece calls for a follow-up instruction, and an answer that needs redoing calls for a rewrite. Make the feedback clear and specific, since Claude works best with instructions of that kind.